# Troubleshooting: Claude Code Remote Control won't start or keeps failing

These entries cover Remote Control, the Claude Code feature run with `claude remote-control` in a terminal or with the `/remote-control` command.

**Symptom:** `Remote Control is only available when using Claude via api.anthropic.com`
**Cause:** Claude Code is reaching Claude some other way. Remote Control requires api.anthropic.com, and this message is classed as an authentication error.

**Symptom:** `The answer was not the server's. A proxy may have answered in its place.`
**Fix:** Confirm that your proxy or network allows traffic to `api.anthropic.com`. Then start again:

```bash
claude remote-control
```

**Symptom:** `Remote Control is disabled by your organization's policy` or `Remote Control was turned off by your organization's policy`
**Cause:** Your organization's policy blocks the feature.

**Symptom:** `Your organization requires Trusted Devices for Remote Control, but this device is not enrolled`
**Cause:** The organization has made Trusted Devices a requirement for Remote Control, and this device lacks enrollment.

**Symptom:** `Trusted devices now required — run /remote-control to start a new session`
**Fix:** Do what the text says and begin a fresh session with `/remote-control`.

**Symptom:** `Claude Code stopped because of a problem with your sign-in or organization settings`, displayed in a Remote Control session
**Fix:** This message doesn't identify the problem. Go to the terminal where `claude remote-control` is running, find `Session failed:`, and read the error that follows it.

The first two entries both mention `api.anthropic.com` but differ. One concerns how Claude Code is using Claude, and the other concerns whether the network lets that host through.